Country, currency and financial year end do not have to be asked of an owner whose bookkeeping software is already connected, because the ledger's organisation record can supply them. Claude is instructed to read that record as soon as the first accounting ledger connector goes live, ahead of the recipe run, and to accept whatever fields the connector makes available. This ledger-first rule belongs to the `smb-onboard` skill of Anthropic's Small Business plugin.